**`tests/test_platform_seams.py` and `scripts/verify_all.py`**

`tests/test_platform_seams.py` in Anthropic's commerce-agents repository constructs each platform client with placeholder credentials and checks that both Messages API runtimes bind it. It also checks that each platform's environment reaches `ClaudeAgentOptions` in both Agent SDK runtimes. `scripts/verify_all.py` runs both Managed Agents deploy dry runs. No test holds cloud credentials, so no live platform conversation runs in the test suite. The deployment guide advises running one on the target platform before relying on it.